**Q: Weird one. My check for `credential-exposure` on a plugin's scan result used to match, and after updating the Anthropic C# SDK it never does. No exception, nothing. Any idea?**

The value was respelled. In version 13.21.0 of the Anthropic C# SDK (2026-12-14), the plugin field `content_scan.reason` became an enum, and its values changed from kebab-case (words joined by hyphens) to snake_case (words joined by underscores). So `credential-exposure` became `credential_exposure`.

The silence you're seeing is expected: code that compares the old strings stops matching, with no error. Search your codebase for every comparison against `content_scan.reason`, not only this one, and update each hyphenated value to its underscore form.